Enterprise admins who want the connectors and practice-area plugins from Anthropic's "Claude for the legal industry" release can turn them on in workspace settings; the tools are offered in Claude Cowork and are open source. Anthropic said the updates built on the model that it then ranked as its most capable publicly available one for long-document work and legal reasoning, Claude Opus 4.7.